# Picking a visibility level for a Claude Code skill

How much Claude sees of a skill, and whether the skill shows in the `/` menu, can be set per skill name in Claude Code. Listing both name and description to Claude is `"on"`, which is also how an unlisted skill is handled. Giving Claude just the name is `"name-only"`. Hiding the skill from Claude is `"user-invocable-only"`. Those three all keep it in the menu, whereas `"off"` hides it from Claude and the menu alike. These values go in the `skillOverrides` setting.